The lowest allowed compaction trigger, 50,000 tokens, added little saving over a 90,000-token trigger on Claude Haiku 5.5. The trigger is the prompt size at which compaction at a token threshold summarizes a Messages API conversation. Anthropic's October 21, 2026 test put the cost per request at $0.00166 USD for 50,000 and $0.00181 USD for 90,000, against $0.00605 USD for the default of 150,000. All three figures are counted from the request after the first compaction through the last compaction.